"Every AI-drafted reply goes past an agent before it's sent," the support manager tells the company's AI governance counsel. Asked how often agents edit those drafts, he admits it hardly ever happens. Does that count as human review?

Anthropic's claude-for-legal repository has a skill that takes a position on this. The aia-generation skill in its AI Governance plugin runs AI impact assessments, and its intake has Claude ask how often the human reviewer actually changes the AI's output. The skill's view is stated directly: "If the answer is 'rarely' — the human isn't really reviewing; they're rubber-stamping." Its default assessment template carries the distinction forward, recording the human in the loop as "Always," "Nominally (rubber-stamp risk)" or "No." The assessment is a draft for attorney review, so counsel still makes the final call.